**Q: What does the iteration loop look like for the Claude Go SDK's work poller on a self-hosted Managed Agents environment? Channels? Callbacks?**

It's an iterator. Build the mid-level poller with `environments.NewWorkPoller`, advance with `poller.Next()`, read the item with `poller.Current()`, and check `poller.Err()` afterwards.

```go
poller := environments.NewWorkPoller(ctx, client, environments.WorkPollerOptions{
    EnvironmentID:      environmentID,
    EnvironmentKey:     environmentKey,
    BlockMs:            param.Null[int64](),
    ReclaimOlderThanMs: param.NewOpt[int64](2000),
    Drain:              true,
    AutoStop:           param.NewOpt(false),
})
for poller.Next() {
    item := poller.Current()
    dispatch(item) // your own code: skip non-session items, start a container
}
if err := poller.Err(); err != nil {
    return err
}
```

`WorkPollerOptions` carries six fields: `EnvironmentID`, `EnvironmentKey`, `BlockMs`, `ReclaimOlderThanMs`, `Drain` and `AutoStop`. The example passes `param.NewOpt(false)` for `AutoStop` because the launched container makes the stop call, and a null `BlockMs` for non-blocking polling.